An engineering manager at a logistics firm has three tickets from her team, all about Model Context Protocol (MCP) tools. One says the output is laid out confusingly, one says the layout keeps changing, and one says nobody knows who the output is meant for. She assumes these belong to three different community groups.

All three go to the MCP Core Primitives Working Group, whose current focus is exactly these three problems with tool results:

- **Shape**: the result contract mixes format and audience across several fields.
- **Stability**: clients have no guarantee that a result type stays the same.
- **Audience**: a result's fields encode its format without saying where it should go.

She can sort each ticket under the matching heading and follow the proposals in the `modelcontextprotocol/core-primitives-wg` repository.